A screencast author finds the animated working indicator in Claude Code distracting on video. He would rather viewers saw one plain sentence about progress in that spot.

He can swap it with a mod, a Claude Code plugin with JavaScript hooks. The indicator is the `Spinner` render site, a named place whose drawing a `ui.render` hook can change. To replace Claude Code's drawing at a site, the hook returns its own tree of elements and doesn't call `next`:

```javascript
let calls = 0

on('tool.call', async ($, e, next) => {
  calls += 1
  $.ui.invalidate('ui.render')
  return next(e)
})

on('ui.render', { component: 'Spinner' }, async ($, e) => {
  const { Text } = $.ui.resolve(e)
  return Text({ children: ['Claude has made ' + calls + ' tool calls'] })
})
```

While Claude works, a line such as `Claude has made 2 tool calls` shows and Claude Code's spinner doesn't. One site can't be replaced this way: the `AskUserQuestion` dialog.